**`betas` in a custom skill request**

`betas` is the list of beta identifiers passed to `client.beta.messages.create` in the Anthropic Python SDK. The `test_skill` helper from the Claude Cookbook custom Skills tutorial, published October 15, 2025, gives it three values when running a custom skill: `code-execution-2025-08-25`, `files-api-2025-04-14` and `skills-2025-10-02`. The management calls under `client.skills` (create, list, delete) differ: the Skills API is generally available (GA) in SDK 2.x, so they need no beta header.

```python
response = client.beta.messages.create(
    model="claude-sonnet-5-5",
    max_tokens=4096,
    container={"skills": [{"type": "custom", "skill_id": skill_id, "version": "latest"}]},
    tools=[{"type": "code_execution_20250825", "name": "code_execution"}],
    messages=[{"role": "user", "content": test_prompt}],
    betas=[
        "code-execution-2025-08-25",
        "files-api-2025-04-14",
        "skills-2025-10-02",
    ],
)
```